**Capturing `session_id` inside the `query()` loop**

`session_id` should be saved as soon as a Claude Agent SDK result message appears in the `query()` loop, ahead of any check for success. Ordering it this way means an error result still supplies the ID. Connection or process failures are the exception: they yield no result message, so the variable keeps its initial value, `None` in Python or `undefined` in TypeScript. Python tests `isinstance(message, ResultMessage)`, and the TypeScript equivalent is `if (message.type === "result") { sessionId = message.session_id; }`.

```python
import asyncio
from claude_agent_sdk import query, ClaudeAgentOptions, ResultMessage


async def main():
    session_id = None
    try:
        async for message in query(
            prompt="Analyze the auth module and suggest how to refactor it to use JWT",
            options=ClaudeAgentOptions(allowed_tools=["Read", "Glob", "Grep"]),
        ):
            if isinstance(message, ResultMessage):
                session_id = message.session_id
                if message.subtype == "success":
                    print(message.result)
    except Exception as error:
        print(f"Session ended with an error: {error}")
    return session_id


session_id = asyncio.run(main())
```